Code that parses the response to a Send Events request for a Claude Managed Agents session on Amazon Bedrock (beta) has six kinds of event to handle in `data`. A user message comes back as `BetaManagedAgentsBedrockUserMessageEvent` and an interrupt as `BetaManagedAgentsBedrockUserInterruptEvent`. A tool approval or denial is a `BetaManagedAgentsBedrockUserToolConfirmationEvent`, and a custom tool's result is a `BetaManagedAgentsBedrockUserCustomToolResultEvent`. A mid-conversation system message appears as `BetaManagedAgentsBedrockSystemMessageEvent`, and an answer to an `agent.mcp_elicitation` event as `BetaManagedAgentsBedrockUserMCPElicitationResponseEvent`. All six fall under the type `BetaManagedAgentsBedrockInputEvent`.